A report saved on disk has a file size, but Claude's limits and costs are measured in tokens. To estimate what the PDF and its accompanying question amount to on Claude Opus 5.6, read the bytes, encode them as base64 text, and build user content from a `document` block and a `text` block. Base64 is required, since counting rejects `url` and `file` sources. The Anthropic Python SDK call that returns the estimate is `client.messages.count_tokens`.

```python
import base64

with open("/path/to/document.pdf", "rb") as pdf_file:
    pdf_base64 = base64.standard_b64encode(pdf_file.read()).decode("utf-8")

content = [
    {
        "type": "document",
        "source": {"type": "base64", "media_type": "application/pdf", "data": pdf_base64},
    },
    {"type": "text", "text": "List the main findings of this report."},
]

client = anthropic.Anthropic()
response = client.messages.count_tokens(
    model="claude-opus-5-6",
    messages=[{"role": "user", "content": content}],
)
print(response.json())
```